The Vanguard connector in Claude for Financial Advisors brings information on Vanguard's model portfolios and advisor investment solutions into Claude. Anthropic lists it among the new connectors, which give Claude access to the custodians, asset managers and wealth technology providers that advisors rely on. Its purpose is to let advisors draw on Vanguard's research, portfolio construction and asset allocation expertise when making decisions for clients.